**Q: Wouldn't it be friendlier if anthropic-sdk-typescript checked media types and lengths before sending a request, and tidied the request up along the way?**

The repository's CLAUDE.md tells contributors to do neither. The SDK sends what the caller passed, and it doesn't hoist, merge, reorder, default or drop parts of a request the caller built. Validation is left to the API, which rejects media types, lengths and formats it doesn't support, and the caller gets an actionable error. A client-side check is for something the API never sees, such as the size of a local file. If the client needs a cap for its own safety, that cap has to be configurable.